Qase Test Management, a plugin on the Claude marketplace that integrates with the Qase Test Management Platform, lists 13 tools. Eleven have names beginning with `qase_`: `qase_api`, `qase_case_upsert`, `qase_ci_report`, `qase_defect_upsert`, `qase_discover_tools`, `qase_get`, `qase_project_context`, `qase_regression_run`, `qase_result_record`, `qase_run_upsert` and `qase_triage_defect`. The remaining two begin with `qql_`, namely `qql_help` and `qql_search`.